`OfText` is the field of `anthropic.BetaToolResultBlockParamContentUnion` through which a handler for the Claude Go SDK's beta tool runner returns text, as a pointer to a `BetaTextBlockParam`. Setting `CacheControl` on that inner block requests prompt caching for the output. The handler makes this choice because the `cache_control` of the surrounding `tool_result` block is not currently settable through the Go runner.

```go
return anthropic.BetaToolResultBlockParamContentUnion{
	OfText: &anthropic.BetaTextBlockParam{
		Text:         fmt.Sprintf("Found 3 documents matching: %s", input.Query),
		CacheControl: anthropic.NewBetaCacheControlEphemeralParam(),
	},
}, nil
```